**`!fast` in Claude Tag**

`!fast` brought fast mode to Claude Tag in Slack with the Claude Code 2.1.290 release (October 5, 2026). Mentioning Claude with `!fast` switches the thread to fast mode and moves it to Opus if needed. `!fast off` switches the thread back. While the mode is on, Claude's replies show (fast).

```text
@Claude !fast
@Claude !fast off
```